**Q: So I've got a service account made in our Anthropic organization, great. Now how do I put it in a workspace from Go, and check which workspaces it's already in?**

The nested service `client.Organization.ServiceAccounts.Workspaces` in the Anthropic Go SDK handles that. Pass the service account ID as the string argument to either method.

To check membership, call `List`, which sends GET /v1/organizations/service_accounts/{service_account_id}/workspaces and returns `*pagination.PageCursor[anthropic.ServiceAccountWorkspaceMember]`. To add the account to a workspace, call `Add`, which sends POST to the same path and returns one `*anthropic.ServiceAccountWorkspaceMember`.

```go
// client is your SDK client; ctx is a context.Context.
var query anthropic.OrganizationServiceAccountWorkspaceListParams
page, err := client.Organization.ServiceAccounts.Workspaces.List(ctx, serviceAccountID, query)

var body anthropic.OrganizationServiceAccountWorkspaceAddParams // fill in before calling
member, err := client.Organization.ServiceAccounts.Workspaces.Add(ctx, serviceAccountID, body)
```